Beatriz Gill keeps a volunteer roster as an artifact published to claude.ai from Claude Code, with entries stored in the artifact's database. She has two worries. She wants to drop one outdated field from an entry without replacing everything else in it, and her home connection tends to cut out in the middle of a publish.

Claude Code 2.1.273 improved both. For database writes, an update can now remove a single field, where before that meant rewriting the whole document. For publishing, the release handled the case where the connection drops after the publish has already reached claude.ai: the publish is re-sent safely, and it neither fails nor creates a duplicate version. Beatriz can clear the old field on its own, and a dropped connection at that stage no longer leaves her with two copies.